**Reference: the feature path's arithmetic**

In the Claude for Manufacturing plugin, the quote-build skill's feature path estimates machine hours by formula. It runs whenever a confirmed geometry estimate exists, whether or not Fusion is available, and works one operation at a time from the estimate's `features` rows.

Cut time for each feature comes from the plant's cutting data for the material and tool class, which gives SFM and chip load:

```
spindle speed = SFM × 3.82 ÷ tool diameter
feed          = speed × chip load × flutes
time          = cut length ÷ feed
tool changes  = count × Tool change min
```

Tool diameter, flutes, stepover and depth of cut are assumptions and are named on the op. At Gate 3 the estimator confirmed the operation list; the tooling was not part of that confirmation. Chamfers follow rule 7.7: use the effective cutting diameter or the plant's fixed feed, never the tool's nominal diameter.

The other components are looked up. Setup hours come from the operation's machine class in the `Machine classes` table, and both setup and tool-change time carry their basis tags. Outside processes add no machine time; a lead time such as "black oxide, 5 working days per lot" goes to the date check.

Two gaps have fixed handling:

| Gap | Result |
|---|---|
| No cutting data for the material | No cut time can be computed. The op's run falls to rung 4 (first principles) unless the estimator enters data, which makes it `estimator_entered`. |
| No row for a tool class, such as a reamer or chamfer mill | Time the element on the nearest existing row, name that row as a stand-in, and mark the element rung 4. |

A handbook SFM or a "typical" feed is never used to fill a missing row; the skill calls that "a rate the model invented, with a unit."